NOT_MET and INSUFFICIENT are two ratings for required criteria in the rubric of the Prior Authorization Review Skill, found in Anthropic's anthropics/healthcare GitHub repository. Under Lenient Mode, the default policy in `rubric.md`, both lead to a PENDING recommendation, but the follow-up differs. A required criterion rated NOT_MET prompts a request for additional clinical documentation. One rated INSUFFICIENT prompts a request for the specific missing documentation. The resulting recommendations are drafts that the payer's professionals review.